Omar tests his travel-rebooking agent against live airline systems, and the timings jump around so much that he can't tell whether Claude or a slow backend is responsible.

The eval in the Claude Cookbook's latency guide for the Claude API removes those outside factors. Its tools are simulated, and every call gets the same fixed network time, so the timings isolate the model. It also runs all 154 tasks three times to minimize nondeterministic variance.

Omar can copy that design by replacing the airline lookups with simulated tools, holding network time constant in his calculations, and repeating the full task set three times for each configuration. The resulting numbers suit comparisons between configurations. They understate what travelers will experience, because his real backend services and network add latency of their own that such timings leave out.